Developers working without an SDK can manage persistent agent memory in Claude Managed Agents through direct HTTP requests that carry the public beta header `agent-memory-2026-07-22`. Archiving a store uses `POST /v1/memory_stores/{memory_store_id}/archive`. Its text files are listed with `GET /v1/memory_stores/{memory_store_id}/memories`, and one file is addressed by `POST /v1/memory_stores/{memory_store_id}/memories/{memory_id}`. The change history comes from `GET /v1/memory_stores/{memory_store_id}/memory_versions`. All of these routes extend one root, `/v1/memory_stores`, which itself accepts a `POST` to create a store.